A backend developer has just inherited a billing service written by a team that has since moved on. She wants Claude to help her see how the pieces connect, suggest where to restructure the code, and find her way around it, and she wonders whether there is a plugin for that.

Serena is one such plugin in the Claude plugin marketplace. It is an MCP server for semantic code analysis, which means it works with the meaning and structure of code. Its listing names three things it provides: intelligent code understanding, refactoring suggestions, and codebase navigation. Serena delivers these through integration with the Language Server Protocol. After installing it, she can ask Claude something like "Show me where the authenticate function is defined" and use the semantic tools Claude has gained.